No matter what the administrator of a library cataloging assistant tries, the Claude Console won't let her pick a replacement back-end account for the product's OAuth app. A departing contractor had archived both the old account and a workspace.

The assistant uses Linked billing, in beta on the Claude API, so libraries pay for Claude usage through their own Claude organizations. Two settings matter here: the operator service account, which bills linked customers, and the default workspace, where requests with customers' own access tokens run.

When only the operator account is archived, an admin can select a new one on the **Client authentication** tab. When the default workspace is archived as well, the Console can't select a new service account. She has to contact [Anthropic support](https://support.claude.com/en/articles/9015913-how-to-get-support). Nothing bills as the app until it has a new operator service account.